`disableSshSavedPasswords` turns off saved passwords for Claude Desktop SSH remote sessions on Windows when it is set to `true`. Without it, the sign-in dialog offers a **Remember password for `<host>`** checkbox whenever the session's host asks for the account password. Set it before devices start to use the OpenSSH client, and put it on the device as a key in Claude Code managed settings. It can't be delivered by the Enterprise Admin Console or by a bootstrap server.